**Can I disconnect a Sign in with Claude user by hand, without writing code?**

Yes, through the Claude Console, where you unlink by connection ID, the identifier of the link between your app and the user's account. With the Admin role, open your app from the OAuth apps page, then:

1. On **User events**, find the user's `sub` (a claim from their ID token) and copy their most recent **Connection ID**.
2. On **Overview**, locate the row with that ID.
3. Choose **Unlink** from the row's menu and confirm.

If you can't find the ID, ask the user to unlink on claude.ai instead. Check the ID before confirming, since an unlink can't be undone. Sign in with Claude is in beta.